**Q: My parser for the Claude Compliance API feed hit a `marketplace_updated` activity with an empty `updates` array. Is that a bug in the API?**

No, an empty array is expected in some cases. In `GET /v1/compliance/activities`, `marketplace_updated` records that an admin updated an organization marketplace, identified by `marketplace_id`. The `updates` array lists the setting changes applied in that update. When the update changed no recorded setting, such as a sync, there is nothing to list, and the array is empty. The relevant fields of such an activity look like this:

```json
{
  "type": "marketplace_updated",
  "updates": []
}
```

The `updates` field is also optional, so a parser should accept three cases: an array with entries, an empty array, and no `updates` field.